**Quick one: is training on data that a Claude API feature stores something I have to opt out of?**

No opt-out is needed, because it works the other way around. Some Claude API features necessarily require storage, and Anthropic commits that the data retained for them is never used to train models unless you have given express permission. Using a feature that stores data therefore doesn't put that data into model training. The commitment comes alongside two others for such features: Anthropic retains only what the feature technically needs, and it purges retained data on the shortest practical time to live (TTL).